**What is visible to the network provider behind an MCP tunnel?**

Connection timing, byte-volume and your tunnel's assigned `*.tunnel.anthropic.com` subdomain are visible to the transport provider. The egress IP address and a fingerprint of the host running the cloudflared connector reach it as well. The payloads of Model Context Protocol (MCP) requests and responses stay unreadable to it. For MCP tunnels on Claude Platform that provider is Cloudflare, a subprocessor for this research preview, whose use of the metadata is limited by its agreement with Anthropic.